**Clean rebuilds and path styles for Zoom SDK builds on Windows**

Building a Zoom Windows SDK project with MSBuild from cmd.exe or PowerShell takes ordinary Windows paths and single-slash switches such as `/p:Configuration=Release /p:Platform=x64`. In git bash, the `.vcxproj` project path works with either slash direction, and a clean rebuild is requested with the double-slash switch `//t:Rebuild`. The build-errors guide of the Zoom plugin, in Anthropic's knowledge-work-plugins repository, records these points and gives this command for the Windows shells:

```cmd
"C:\Program Files (x86)\Microsoft Visual Studio\2022\BuildTools\MSBuild\Current\Bin\MSBuild.exe" ^
  ZoomSDKSample.vcxproj /p:Configuration=Release /p:Platform=x64
```